A wedding planner uses Claude to brainstorm a surprise gift for her business partner and doesn't want the conversation cluttering her list of past chats. Her habit so far has been to clean up such conversations by hand afterward.

An incognito chat in Claude fits this case. Incognito chats are temporary conversations that are saved neither to chat history nor to Claude's memory. She starts a new chat outside of a project and clicks the ghost icon in the upper right corner.

Temporary does not mean erased at once. An incognito chat is still retained for 30 days by default. Where an organization has a custom data retention setting, which is available for Enterprise plans, the chat can be kept longer in accordance with that setting.